Before a quarterly cleanup, an engineering manager at a weather data startup asks which environments are old, which were touched recently and which have already been retired. Three attributes in the Anthropic Terraform provider's `anthropic_beta_environments` data source answer this for each entry in `items`.

`created_at` records when the environment was created, `updated_at` when it was last updated, and `archived_at` when it was archived. All three are strings holding RFC 3339 timestamps. `archived_at` is null if the environment is not archived, so a null check separates the two groups. Setting `include_archived` brings the archived ones into the response.

```hcl
data "anthropic_beta_environments" "all" {
  include_archived = true
}

output "not_archived" {
  value = { for e in data.anthropic_beta_environments.all.items :
    e.id => e.updated_at if e.archived_at == null }
}
```